Ngozi is adding live delivery to the MCP server for her clinic-scheduling product. She needs to know which message goes out first, how messages are labeled, and how to end cleanly.

SEP-3415 (Final, created 2026-10-05), the MCP Events extension, has `events/stream` follow the conventions of the core `subscriptions/listen` stream. A confirmation, `notifications/events/active`, comes first with `cursor`, `truncated` and `heartbeatMs`:

```json
{"jsonrpc":"2.0","method":"notifications/events/active","params":{"cursor":"historyId_99840","truncated":false,"heartbeatMs":15000,"_meta":{"io.modelcontextprotocol/subscriptionId":1}}}
```

Each event then arrives as `notifications/events/event`. Every notification carries the subscription ID, which is the `id` of the `events/stream` request, in `_meta`. To close the stream gracefully, her server sends an empty result, `StreamEventsResult`, as the final frame. If the subscription is invalid, the server instead responds immediately with a JSON-RPC error and opens no stream.